# Worked example: one user's morning in Claude Desktop under the Enterprise Admin Console

Priya's company manages Claude Desktop with the Enterprise Admin Console and uses an inference provider, the service that answers the app's model requests. Each step shows where her data ends up.

**She signs in with her Claude account.** That account exists only so she can sign in and receive her settings. Anthropic stores a sign-in record, which can include her email address, IP address, user agent, city-level location, sign-in method, and the time. The token issued to her app and her browser session's secret are each kept as a hash, not as the value.

**She signs in to the provider.** The app sends none of her Claude account credentials or tokens to the provider. Anthropic doesn't hold the token from this provider sign-in either.

**She uploads a spreadsheet to a project.** The file, the project, her conversation history, and memory stay on her laptop, and Anthropic doesn't store them. Once Claude reads the spreadsheet, what it read is part of the conversation, which goes to the provider.

**Claude uses a skill from a company plugin.** The console holds the marketplace location and installation settings, not the content, which lives in the company's repositories or on devices. The skill text that Claude reads follows the same route as the spreadsheet, into the conversation and on to the provider.

**She opens a site in the built-in browser, which makes a site safety check request.** Anthropic logs her account ID, IP address, the request's timestamp, and her OS/Chrome version, as it does for such requests from Claude in Chrome. If the site is on Anthropic's site safety list, its host name goes into a separate record that has no account ID, organization ID, or IP address.